**My check for `status == "open"` never matches on review cases from the Claude API, even though I can see open ones. What am I missing?**

You're comparing an object to a string. In a response from List Review Cases (`GET /v1/compliance/review/cases`, beta compliance API), a case's `status` is an object, and the word you want sits in its `type` field:

```json
"status": {
  "type": "open"
}
```

Compare the inner `type` instead. `"open"` means Anthropic is waiting for a response to the case. A closed case has `type` set to `"closed"` and also carries a `reason` object that says why it closed. The mix-up is easy to make, because the `status` query parameter that filters the list does take a plain `open` or `closed`.